An Owner on an Enterprise plan restricted the models that staff can use in Claude Code. An operations manager then mentions that Cowork doesn't seem bound by that list, and the Owner wonders whether moving to per-team configurations would close the gap.

Changing modes wouldn't close it. The restriction is an `availableModels` list in Claude Code server-managed settings, the configuration that Owners save at **Organization settings > Claude Code > Managed settings** on claude.ai. On Enterprise plans, claude.ai doesn't apply an `availableModels` list from server-managed settings to Cowork.

That holds in both modes: organization-wide mode, where one configuration serves everyone, and group-based mode, where each member gets a group's configuration or the **Everyone else** catch-all. Copying the list into every group configuration and the catch-all therefore still leaves Cowork outside it.